On her laptop, a site reliability engineer for a ski-resort booking system has `agent-identity/signing-key.pem`. The agent server runs in Kubernetes, and it needs that private key before it can sign tokens that tell the tool gateway which agent is calling.

This is a setup step of agent identity in self-hosted Claude Managed Agents. On Kubernetes, the key reaches the server through a secret. She creates it in the `cma-server` namespace:

```bash
kubectl -n cma-server create secret generic cma-agent-identity --from-file=agent-identity/signing-key.pem
```

Next, she names that secret in the server chart's values file by setting `server.agentIdentity.secretName` to `cma-agent-identity`.

Both actions are needed: the command stores the key, and the values file points the server chart at it. The setup then continues in the settings file, where the `agent_identity` section uses `key_file: /run/cma-server/agent-identity/signing-key.pem`.